**Stopped halfway through dozens of subagents**

Killing a large multiagent job partway would normally mean spending the same tokens again. Anthropic's Python orchestration mode example for the Claude API avoids this by recording each finished subtask's result on disk; on the next launch, recorded subtasks are answered from the file and only incomplete ones run. Two limits matter. Repeats are caught between separate runs, but not among prompts in the same wave of parallel work. And old answers persist until the file is deleted, which is the way to begin from nothing. The mechanism is the content-addressed journal, accessed through `journaled`.